Sam runs a weekend coding workshop, and several attendees' Claude Code install commands return a web page instead of the script. Nobody's output quotes "App unavailable in region," so Sam needs a way to get laptops working.

This failure can stem from network issues, regional routing or a temporary service disruption. The first remedy is to wait a few minutes and rerun the original command, since the issue is often temporary.

The second is another install method. On macOS, use Homebrew:

```bash
brew install --cask claude-code
```

On Windows, use WinGet:

```powershell
winget install Anthropic.ClaudeCode
```

Sam should warn attendees about one tradeoff: a Homebrew or WinGet install doesn't update itself by default, unlike a native install. Anyone seeing a bare 403 in a supported country should check network connectivity first, because these installers reach the same hosts.